Custom roles on Claude Enterprise plans let admins control which connectors specific users see. A connector gives Claude access to a tool the team uses, such as GitHub or Google Drive. A user on a custom role sees only the connectors that their roles include. Built-in roles behave differently: a user on a built-in role sees every connector that has been enabled org-wide.